An agent that makes many tool calls or edits code iteratively usually needs a fresh Claude API call at every step. A coding assistant answering code base questions or offering auto-complete keeps a code summary or the relevant sections in its prompt. A chat agent carries long instructions or uploaded documents through a lengthy conversation, where cost and latency matter. All three resend consistent content, and the feature that fits them is prompt caching, enabled in the Messages API with `cache_control`.